**What does low effort actually change on Claude Sonnet 5.6? Does it equal "no thinking"?**

It reduces thinking without disabling it, since Claude Sonnet 5.6 has no off setting. Effort is the Messages API parameter that controls how much the model thinks, and at `low` three things happen: Claude Sonnet 5.6 does less thinking overall, it can skip thinking entirely on simpler requests, and it does less checking of its own work. Skipping is possible but not guaranteed, so responses can still begin with `thinking` blocks and your code must handle them. If your application used to run with no thinking on an earlier model, `low` is the level to start from. In Python, pass `output_config={"effort": "low"}` to `client.messages.create`.